What may your app trim or rewrite once a chat moves to Claude Opus 5.6? Coming from Claude Sonnet 5, Claude Sonnet 5.5, or Claude Opus 4.1, 4.5, 4.6, 4.7, 4.8, 5, or 5.5, past turns stay as they were and each thinking block is returned to the Messages API; only a move from Claude Sonnet 5.6 omits that pair of steps. No starting model is exempt from resending the whole history after a model change. Summaries can run long too, so allow space for them if you use compaction.